**Q: Billing check. My first Claude API request has tools and thinking on, and Claude comes back asking to run a tool. Which parts cost what?**

Split that first turn into two halves. Going in, you have the tools configuration and the user message. Coming out, you have a thinking block (Claude's reasoning), a text response and a tool use request.

Each of the three output components is billed as output tokens, so the reasoning and the tool request are charged the same way as the visible text. For space, the rule is broader: all five components, input and output alike, count toward the context window, which is all the text the model can reference while it generates a response, including that response.